**A colleague says self-written summaries are off limits with preserved thinking. True even when no old turns are carried over?**

Your colleague is overstating it. On models with preserved thinking, such as Claude Fable 5.1, the Claude API's prefix check validates earlier thinking blocks against the conversation that produced them. The problem with a summary from your own code concerns turns you keep after it. If you send only the summary and the next instruction, together as one user message, no earlier thinking is sent, and the thinking Claude produces from then on is valid. In Python:

```python
my_summary = "The recipe app's testing starts on March 3, 2026."
messages = [
    {"role": "user", "content": my_summary + "\n\nWhich day should the release go out?"}
]
```

Adding old turns with thinking blocks behind that summary is what fails the check.